**Avoiding a delayed server tool or MCP connector call**

A server tool call or MCP connector call that a Claude Messages API response leaves without a result starts only when the application sends its next request. An application that pauses several minutes for a test run would therefore postpone that call as well. With async tools, such a pause comes from holding Claude's call to the wait tool. When a response with `stop_reason` `tool_use` contains both a wait call and an unfinished `server_tool_use` or `mcp_tool_use` block, answer the wait call without holding it.